Position, problem, remedy: that is the order of the text the Claude API sends when it rejects a returned thinking block with a 400 `invalid_request_error`.

```text
messages.{i}.content.{j}: Invalid `signature` in `thinking` block. The block is bound to a different conversation. Remove the block, or set `thinking.block_binding.prefix_mismatch_behavior` to "drop_block".
```

The path at the start identifies only the first block that failed. Receiving this text means the block did not pass the prefix check, which concerns the `system`, `tools`, and messages preceding it.